**If I base64 the runner's secret first, is it OK to pass it on the command line?**

No. For Claude Code self-hosted runners behind the Agent Proxy (public beta), the secret a runner starts with never goes in a command's arguments, and encoding it doesn't change that. Write it to a file and hand the runner the path with `--environment-secret-file`. A path in the arguments is acceptable.

On-demand runners have a timing catch. The orchestrator removes the file named in `CLAUDE_RUNNER_WORK_ORDER_FILE` once your `spawn-runner` hook exits, so the hook has to copy it first. For on-demand VMs, use your platform's secret delivery and keep the secret out of user data and instance metadata.